A two-person team has a trip-planning chat app built on the Claude API. Travelers like the conversation, but the app can work only with what they type in. The team wants the assistant to reach outside services, so that travelers can get more done inside the chat.

Remote MCP servers fit this goal. These are servers, deployed by various companies, that provide remote access to services and tools through the MCP protocol. Connecting one expands the capabilities available to two groups: the developers who build the app and the end users who talk to it.

The team would connect through the Anthropic MCP connector API. They start by finding a server whose tools are useful to travelers, then review its documentation, security practices and terms. With the necessary credentials ready, they follow the connection instructions from the company behind that server.